**Restricting a JSON value to a fixed set of choices**

When a field in Claude's JSON response may take only certain values, such as `A`, `B`, or `C` for a multiple-choice question, list those options in the schema that the Messages API request supplies. With Claude 5.5 and earlier models, capitalization is the one aspect that the restriction leaves out. The mechanism is an `enum` inside a schema for structured outputs, the Claude API feature requested through `output_config.format`.